Substrate Claim Status is a plugin listed in the Claude marketplace. Its function is checking the status of healthcare claims from inside Claude, so the person asking does not have to leave Claude to get the answer. The listing's tagline is "Check healthcare claim status in Claude." One condition applies to its use: a Substrate account is required.